**`group.type` in organization rate-limit entries**

`group.type` is the field that tells you what an entry's limits cover in the response of the Claude API's `GET /v1/organizations/rate_limits`. It takes one of six values:

- `model_group`: a family of models
- `batch`: the Message Batches API
- `token_count`: the Token Count API
- `files`: the Files API
- `skills`: the Skills API
- `web_search`: the Messages API web search tool